**Q: I finished typing in the TypeScript MCP weather server and pointed Claude for Desktop at it, but it won't connect. Did I skip a step?**

Check whether you built it. The TypeScript weather server for the Model Context Protocol has to be built before a host can connect to it. A host is the application that launches and uses the server, in this case Claude for Desktop. Run:

```bash
npm run build
```

The host starts the built file, `build/index.js`, with `node`. For Claude for Desktop, the launch command is `node /ABSOLUTE/PATH/TO/PARENT/FOLDER/weather/build/index.js`, so that file has to be in place before the connection can work.